The holdout set in Anthropic's On-Call Kit replay protocol (`eval/replay.md`) is the group of resolved incidents used to test the playbooks. It must span the failure classes and include page-severity incidents where the team's history has them. The kit's bar of zero harmful (🚫) grades is only meaningful if the paging dimension gets exercised. When history offers no page-severity holdouts, the results file must say that the paging dimension is untested.